`TranscriptsExpiryDays` takes a whole number from 1 to 28 in the Enterprise Frontier Safeguards (EFS) CloudFormation storage template, with 28 as the default. Keep that default unless Anthropic gives another number. The value determines when transcripts expire, and review summaries follow it too unless `ReviewExpiryDays` is shorter. An expired file turns into a noncurrent version, which expires 3 days afterwards. Removal can lag, because Amazon S3 rounds each step up to the next midnight UTC and clears expired objects in the background.